# How to measure preserved-thinking breaks on the Claude API

Each `thinking` block that the Claude API returns carries a `signature` that records the conversation before it. When your harness sends the block back, the prefix check asks whether that earlier conversation is unchanged. These steps produce a measurement of failures that you can trust. The response reports drops in `input_transformations`, a field that appears only with the beta `thinking-binding-controls-2026-08-01`.

1. **Capture at the HTTP layer.** Record the requests as they were sent. If you rebuild a capture from ORM rows or domain objects, you lose sight of the re-serialization that the check catches.

2. **Replay with a key from the same organization.** A conversation that another organization captured still has its thinking blocks dropped on replay. That drop comes without a diagnosis and says nothing about your harness, so use an API key from the organization that produced the capture.

3. **Read the replayed-thinking count first, on every run.** A drop count of zero means little when no thinking was sent back. Three situations cause this: the opening request of a conversation has nothing to replay, short turns may return no thinking block, and a harness that strips thinking leaves the check nothing to examine. Look at the drop count only after you know how many blocks were replayed.

4. **Report first breaks.** Once a block is stale, it fails again on each later request. A figure such as entries per request therefore rises with conversation length and never comes down as the conversation continues. Report how many conversations had a first break and the turn at which each one happened.